Phone Plan is one of the tags, or operation groups, of the Zoom Number Management API, and it contains a single operation. According to the Zoom plugin's reference in Anthropic's `anthropics/knowledge-work-plugins` repository, that operation lists phone number plan information and has the operation ID `Listphonenumberplaninformation`.

```
GET /number_management/plan
```